PDF support in the Claude API processes a document in two ways, using both the extracted text and vision. This dual handling fits chart-heavy material such as slide decks, which are a critical source of information in many domains, financial services among them. The Claude Cookbook recipe on charts and slide decks (March 3, 2024) applies the feature with `claude-sonnet-5-5` to Twilio's Q4 2023 earnings presentation, passing the PDF directly so that Claude takes in its text and its visual elements.